**Q: Any resource handling to watch for when streaming with Claude's tool runner in the Java SDK?**

One thing: close each stream. `runner.streaming()` on a `BetaToolRunner` (the beta helper that runs tools for Claude and manages the loop) produces one `StreamResponse<BetaRawMessageStreamEvent>` per turn, and every one of them should be closed after use. Try-with-resources on the loop variable does that:

```java
for (StreamResponse<BetaRawMessageStreamEvent> stream : runner.streaming()) {
    try (stream) {
        stream.stream().forEach(event -> IO.println("event: " + event));
    }
}
```

The `try (stream)` belongs inside the `for` loop because a new `StreamResponse` arrives with each turn. The outer `stream` variable is the response object, and its `stream()` method supplies the events for that turn.